Setup for the "Agents that remember" workshop (Code with Claude 2026) starts by cloning the cwc-workshops repository, entering the workshop folder and copying the example environment file, into which an `ANTHROPIC_API_KEY` is added:

```bash
cd cwc-workshops/agents-that-remember
cp .env.example .env
```

The participant's organization must be opted into the research preview before going further. Once it is, the bootstrap script is run and its variables are loaded:

```bash
./scripts/bootstrap.sh
source .bootstrap-vars
```